Malicious, spam, graymail or benign: every email gets one of these verdicts, explained in plain language. Reaching it takes up to two stages, a first screen by fast machine learning models and, for suspicious messages, a deeper look by a small LLM at content, sender behavior and authentication, links, attachments and attacker infrastructure recorded in the Threat Graph. A malicious verdict leads to tracing sender domains and links back to their origin, with takedown requests for related infrastructure possible where authorized. Anthropic's case study describes this as Doppel's detection funnel.